**I have a task I can spell out completely. Is there any reason to sit in my terminal while Claude Code does it?**

Probably not. Work with clear requirements is better handed to a Claude Code cloud session, meaning a session that runs on cloud infrastructure against your GitHub repository instead of on your own machine. Ask yourself two things: can you state exactly what has to be done, and do you expect to leave Claude's direction alone once it starts? When both answers are yes, kick the task off in the cloud, go do something else, and come back once it has finished. If you suspect you will want to steer partway through, a local session in Claude Desktop, your terminal, or your IDE is the better fit.